**Q: Claude reads most of my Google Sheets workbook but says it can't read the tab with our BigQuery data. How do I get it to analyze those rows?**

That tab is a Connected Sheet, a tab backed by live BigQuery data. Claude for Google Workspace, the beta sidebar extension for Google Docs, Sheets, and Slides, cannot read or edit Connected Sheets tabs.

The workaround is to give Claude the rows in an ordinary tab. In Google Sheets, use Data, Data connectors, Extract to copy the rows into a regular tab. Then ask Claude your question again and point it at the new tab.